**Should I use Claude Managed Agents or the Claude Agent SDK? I don't want to run my own sandbox, but I keep seeing both mentioned.**

Claude Managed Agents fits what you describe. It is Anthropic's hosted runtime for stateful agents that use tools, and Anthropic takes care of three things on your behalf: the sandbox, executing the tools, and managing context. Your application defines the agent, starts a session, and exchanges events with it.

The Claude Agent SDK is the choice for the opposite need. Pick it when you want full control over the agent loop and over how the agent is deployed. Since you want the sandbox handled for you, start with Managed Agents.